A media company has finished with the Amazon S3 bucket that held safety data for its newsroom research assistant. To save setup time, an engineer suggests handing the bucket, its encryption key and its roles to a sister company that has its own Claude organization.

The bucket was customer-owned storage for Enterprise Frontier Safeguards (EFS), a beta feature of Claude Platform. Once a workspace has used such a bucket, three things should be treated as tied to the organization that used it:

- the bucket name,
- the KMS key,
- the IAM roles.

The condition is use by a workspace, and the newsroom workspace did send data there. The engineer therefore treats all three as belonging with the original organization, including while he detaches the bucket through the Admin API and deletes its External Storage, Anthropic's record of the bucket.